A web-design agency runs one site-review agent per client and produces a monthly statement listing the work done for each. Right now a person reads figures off a dashboard and types them in, and the agency wants a scheduled job to pull them instead.

The agents are built on Claude Managed Agents (beta). For programmatic reporting on session usage, the fitting tool is the Usage and Cost Analytics API, which can group that usage in two ways:

* `agent_id` gives usage by agent.
* `session_id` gives usage by session.

Since each client has its own agent, grouping by `agent_id` yields the per-client summary. Grouping by `session_id` yields the lines for individual review runs. The Claude Console offers a manual counterpart for token usage by agent, with **Group by** set to **Agent** on the Usage page.